**Tracing each user interaction in Claude Desktop on 3P (beta)**

To follow a single user interaction through its model requests and tool executions, an administrator of Claude Desktop on third-party (3P) can export traces to the organization's OpenTelemetry collector. Each interaction in a chat, task, or Code session becomes a trace, those requests and executions become its spans, and any event emitted while a span is running is stamped with the span's `trace_id` and `span_id`. Traces are in beta and are left out of the export by default. They appear only after `otlpTracesEnabled` is set to `true`:

```json
{
  "otlpEndpoint": "https://otel-collector.example.com:4318",
  "otlpTracesEnabled": true
}
```